`model`, `max_tokens`, `output_config`, `speed` and `thinking` are the five fields that an entry in `fallbacks` supports under server-side fallback, the Claude API beta that retries refused requests on another model. An entry that sets a field which only the request can set triggers a 400 `invalid_request_error`, and the field has to be removed from that entry:

```text
fallbacks.{index}: '{field}' is not a supported field. Supported: model, max_tokens, output_config, speed, thinking.
```